The team behind a managed threat-hunting service receives an email from a client: "Anthropic approved us for a program. Here is a screenshot. Can you switch it on for our account?" The developers have no switch, and a screenshot connects nothing.

Claude Platform handles this with an enrollment link. The service sends requests under a user profile, the record that identifies one end customer's traffic. The steps are:

1. The developer creates an enrollment link for the client's user profile.
2. The developer hands that link to the client.
3. The client links the profile to its own Anthropic organization in the Verification Portal at `portal.anthropic.com`, the site where organizations apply to Anthropic programs such as the Cyber Verification Program.

Some cloud platforms add a step: the developer must also link its cloud accounts.